`between_tools`, sent as `thinking: {"type": "between_tools"}` on the Claude API, already runs Claude Sonnet 5.5 without up-front thinking, and it pairs badly with prompts that forbid thinking. Delete any instruction that tells the model not to think when adopting this setting. Left in place, such wording raises the chance that Claude Sonnet 5.5 emits internal XML tags in the output users see.